**A role's permissions now versus how they changed**

Two questions about a role lead to different parts of the Claude Compliance API. Past events, such as a role being assigned or a permission being added, are audited in the Activity Feed by querying role-based access control activity types like `rbac_role_assigned` and `rbac_role_permission_added`. What the role is granted at present comes from a separate endpoint, List Compliance Role Permissions.